**Order of checks in a bash tool gate**

A handler for the Claude API bash tool can be written as a sequence of gates that each call passes through. The input, found in `tool_use.input`, has one of two shapes: `{"restart": true}` or `{"command": "<string>"}`.

**Gate 1: restart.** Test for `restart` before reading `command`. When it is set, reset the shell session, return a confirmation string, and stop.

**Gate 2: log.** A command is untrusted model output. Record every one.

**Gate 3: operators.** Refuse anything that contains `&&`, `|`, `;`, `` ` `` or `$()`.

**Gate 4: allowlist.** Compare the executable against a list of those you permit. Listing forbidden programs instead, a blocklist, is not sufficient.

Gates 3 and 4 might look like this in Python:

```python
import shlex

ALLOWED = {"ls", "wc", "grep"}
OPERATORS = ("&&", "|", ";", "`", "$(")

def check(command):
    if any(op in command for op in OPERATORS):
        raise ValueError("shell operators are not allowed")
    argv = shlex.split(command)
    if not argv or argv[0] not in ALLOWED:
        raise ValueError("executable is not on the allowlist")
    return argv
```

**Gate 5: isolation and limits.** Passing the checks does not remove the need for isolation. Execute in a container, a VM or as a restricted user, with timeouts and resource limits in force.

**Reply.** Return stdout and stderr combined in a `tool_result`. If the call ends in an error, put the error text in `content` and set `"is_error": true` so that Claude can recover.